In-feed campaigns and asset validation on TikTok Ads can be handled through natural language with a plugin from the Claude marketplace. The same plugin serves advertisers on Meta Ads, where the supported work is image and carousel campaigns together with audience management. Both sets of capabilities belong to Adspirer Ads Agent, listed under the name Adspirer.